What you have in hand determines how you add it to a Claude Team or Enterprise organization. For a plugin zip, choose **Upload a plugin**. To write a plugin in the browser, choose **Create a plugin**. A plugin marketplace repository holding your plugins calls for **Sync from GitHub** or **Sync from GitLab**. A single skill goes in through **Upload a skill** or **Create a skill**, and another source, such as an Anthropic catalog, through **Add marketplace**. All of these options are in the **Add** menu on the **Plugins & skills** page of **Organization settings**.